**Where to state Claude's role and key guidelines for a project**

General background on a project, the key guidelines to follow and the role Claude should play all belong in one place, and Claude does its best work when that place is used for those three purposes. Brevity matters there too, because short wording helps a paid-plan user get more from the context window, even though context is managed automatically for most conversations. The place in question is the project instructions of a Claude project.